**Running the small/fast model in a different AWS region**

Claude Code lets its small/fast model use an AWS region of its own on Amazon Bedrock and on Mantle. On Bedrock, first set `ANTHROPIC_DEFAULT_HAIKU_MODEL` or the deprecated `ANTHROPIC_SMALL_FAST_MODEL`, because the region override does nothing there without one of them. In PowerShell, an override to `us-west-2` reads:

```powershell
$env:ANTHROPIC_SMALL_FAST_MODEL_AWS_REGION = "us-west-2"
```

The override is optional, and the variable that carries it is `ANTHROPIC_SMALL_FAST_MODEL_AWS_REGION`.